The `anthropic-version` header belongs on every request to the Claude Enterprise Spend Limits API. The SDK and the `ant` CLI send it automatically, while a cURL request includes it alongside the `x-api-key` header. When a request fails, the error response follows the standard Claude API error shape. Its body contains a `request_id`, which should be quoted when contacting support.